**No 400 error does not prove the history is intact**

A request to Claude Fable 5.1 can come back without a 400 error even though a thinking block in its history was no longer valid. The same kind of failure can also end in a 400 error, which means that code needs to handle each outcome. The cause is any change ahead of the block, whether an edited system prompt, a different tool list or an altered earlier message. The Claude API mechanism that requires all of this preceding content to stay the same is the prefix check.